**So if my problem gets proved and double-checked in an early round of math-proof's siege, the judge won't burn more rounds just to tidy up the proof?**

Correct. The `/math-proof:siege` skill allows an early conclusion, before round MIN_ROUNDS, once the claims ledger shows the goal settled plus two [AUDIT] certifications from separate verify queries. At that point the judge, the sub-agent planning each round, must choose in the same step between two options: conclude, or raise the goal to a more significant statement and compose a wave (a round's batch of worker queries) for it. The brief tells it, "Do not run further waves merely to reach round {MIN_ROUNDS} or to polish", because the proof-writing steps that follow the rounds do the polishing.